**`undefined` or `unknown field` on a beta union name in Go SDK v2**

When Go rejects a beta union field or constructor name from the Claude Go SDK with `undefined` or `unknown field`, a spelling difference between v2 releases may be the cause. The newest version dropped an extra `s` from six union field names and from two constructors, while earlier v2 versions still have it. Switch to the alternate form: for example, write `OfBetaManagedAgentsAgents` on an older v2 release and `OfBetaManagedAgentsAgent` on the latest.